A graduate student labeling tweets for a linguistics study has two tools defined and wonders whether he must delete one to guarantee that the other runs. He doesn't. In the Anthropic Python SDK, the full `tools` list is still passed, and the `tool_choice` parameter names the tool that must be called:

```python
from anthropic import Anthropic
client = Anthropic()

def analyze_tweet_sentiment(query):
    response = client.messages.create(
        model="claude-haiku-5-5",
        max_tokens=4096,
        tools=tools,
        tool_choice={"type": "tool", "name": "print_sentiment_scores"},
        messages=[{"role": "user", "content": query}],
    )
    print(response)
```

Here `tools` is his list of tool definitions, `print_sentiment_scores` and `calculator`, each with a `name`, `description` and `input_schema`. The model must accept forced tool choice, as Claude Haiku 5.5 does; Claude Opus 5.5, Claude Sonnet 5.5 and Claude Fable 5.1 answer such a request with a 400 error. Other tools in the list may still be called in the same turn.